**Workflow lists, trigger requirements and instances**

Workflows are the subject of four tools in a contract management plugin on the Claude marketplace. Two names end in `List`: `getWorkflowsList` and `getWorkflowInstancesList`. Two refer to triggering: `getWorkflowTriggerRequirements` and `triggerWorkflow`. The plugin offering this set is Docusign, whose marketplace listing says that users can create automated workflows using natural language.